**What going back costs after upgrading self-hosted Claude Managed Agents**

Returning to the older release after moving self-hosted Claude Managed Agents to 0.20.0 can mean giving up data. The upgrade alters the database schema through an irreversible migration, so the way back might be a backup restore, which discards all writes newer than that backup. Clients are affected during the switch too: they can't reach the server while one release replaces the other, which is why the upgrade is scheduled in a maintenance window.